A summary at the end of a phone call, with the user approving the plan beforehand, is how one Claude marketplace plugin handles delegated calling. The caller in this arrangement is an assistant that dials from the user's own number or from a secret line, after the user has told Claude the person to reach and the goal. This assistant is the Popcorn Assistant, and the plugin that provides it is Popcorn.